**Device policy for deploying Claude Desktop with Claude for Government**

Device policy is how a fleet receives the required Claude for Government values: the bootstrap address, which points Claude Desktop at Claude for Government, and the settings that keep the app there. macOS devices take them in a configuration profile, and Windows devices in machine policy. None of the values is a secret. Deliver them ahead of the app, and users land directly on the organization sign-in screen. Whenever a profile changes, fully quit the app and reopen it.